**Q: Has Cowork let Thomson Reuters teams produce things that used to be too much effort?**

CTO Joel Hron told Anthropic that Cowork, Anthropic's agentic product for non-technical knowledge work, "helps teams do work at a scale that was hard to justify before." His example was teams producing survey-based insights, who can now tailor analyses and client-ready materials to different audiences far more efficiently. That tailoring used to be manual, which limited how many versions a team could make, and Hron said Cowork can help parallelize the effort. He added that Thomson Reuters was starting to experience such shifts in its engineering processes with Claude Code, and that Cowork has the potential to drive a similar change in other aspects of the business.